**Q: Memory versions carry some kind of "latest" flag I can check alongside the `anthropic_beta_bedrock_memory` Terraform data source, right?**

They don't. Memory versions have no flag that marks the latest one. To identify the current version, compare version IDs with the read-only `memory_version_id` attribute instead.

In the Anthropic Terraform provider's `anthropic_beta_bedrock_memory` data source, `memory_version_id` is a String in the form `memver_...`. It is the ID of the memory version that holds the memory's current content, so the version whose ID equals this value is the current one.

```hcl
data "anthropic_beta_bedrock_memory" "notes" {
  memory_store_id = "memstore_..."
  memory_id       = "mem_..."
}

output "current_version" {
  value = data.anthropic_beta_bedrock_memory.notes.memory_version_id
}
```